The no-rebase restriction in the Claude Code GitHub Action (anthropics/claude-code-action) is enforced in the system prompt that the action gives Claude. Granting the underlying git tools doesn't lift it, even with an option such as:

```
--allowedTools "Bash(git rebase:*)"
```

In that case, the action's FAQ says, Claude still declines the rebase request and explains the limitation without running the command. To get a branch rebased, do it yourself locally, or use the Claude Code CLI outside the action, and then push the result.